Nobody at the garden-supply wholesaler deployed an "agent" or a "proxy", yet those words fill the history of Claude's Slack configuration. A developer writing friendly labels for the operations team needs a translation.

Claude Tag's Activity Feed event names use their own terms:

| Word in the event name | Meaning | Example |
| --- | --- | --- |
| agent | A Slack channel or Slack workspace | `ccr_agent_created` |
| proxy profile | A Claude Tag Bundle | `ccr_agent_proxy_profile_updated` |
| proxy rule | A domain entry, or the hosts and paths that get a Bundle credential | `ccr_agent_proxy_rule_created` |

Two of these words cover two things each, so a label should not assume that every agent is a channel or that every rule is a domain entry. The Claude Tag API is a beta limited to Claude Enterprise organizations, and events are recorded only while the Compliance API is on.